**I put the sandbox proxy ports in our repo's `.claude/settings.json` and Claude Code seems to ignore them. Why?**

Both `sandbox.network.httpProxyPort` and `sandbox.network.socksProxyPort` are accepted in any Claude Code settings file, but with limits. If `allowManagedDomainsOnly` is set, only managed settings can supply them. Apart from that, Claude Code disregards the ports in project and local settings under any one of these conditions:

- `allowUnsandboxedCommands` is `false` in managed settings, or is `false` in `--settings` without managed settings setting it to `true`.
- `strictAllowlist` is on.
- Managed settings or `--settings` deny a domain.

Unless `allowManagedDomainsOnly` is set, move the ports to your user settings (`~/.claude/settings.json`) or to the managed settings your organization deploys.